**Timing reference: how long each wait lasts in EFS offboarding**

Ending Enterprise Frontier Safeguards (EFS) for a customer on Claude Platform includes several waits, each with its own trigger.

**Seconds, with a 10-minute limit.** Once a platform removes the eligibility mark from a customer's user profile, a retrieved profile usually shows the EFS status as empty within seconds. The field and its empty value depend on the SDK language:

| Language | Field | Cleared value |
|---|---|---|
| JSON | `programs.efs` | `null` |
| Python, Rust | `programs.efs` | `None` |
| Ruby | `programs.efs` | `nil` |
| Java | `programs.efs` | `Optional.empty()` |

C# and Go name the field `Programs.Efs`. If it still holds a value after 10 minutes, some features might remain in effect, so contact the Anthropic account team.

**Until Safety Cases close.** Deleting a user profile with a linked workspace begins by stopping requests and waiting for open Safety Cases to close. Saving or deleting files and results comes next, followed by archiving each linked workspace.

**3 hours.** The API won't delete a user profile while any linked workspace is unarchived. Where a bucket was attached, archiving detaches it, and the API keeps refusing the delete for 3 more hours. The wait applies only to that case. The delete request is the last step.

**Until the account team is consulted.** Deleting the profile doesn't release the customer's storage. The customer keeps the bucket, any key, and Anthropic's access to both, and the platform talks to its Anthropic account team before that access is removed.